Inés is a test engineer checking the usage records of the agents-md mod, the Claude Code built-in that reads `AGENTS.md` files. She needs to know which records to expect and at what moment each one is sent.

The mod sends three events through `$.telemetry.log`, and they exist only where the telemetry plugin is seated. `agents_md_mode` is sent once per fresh load, at `session.start`, with the properties `mode` and `is_interactive`; `mode` is one of `claude-md`, `claude-md-or-agents-md`, `claude-md-and-agents-md` or `managed-only`. `agents_md_load` is sent at the first context of a load, and only in the two modes that load `AGENTS.md`, which are `claude-md-or-agents-md` and `claude-md-and-agents-md`. `agents_md_nested` is sent for a Read that attached nested files, meaning the `AGENTS.md` files of subdirectories, and it carries `mode` and `file_count`.